**Help desk log: four tickets about picking a Claude client in Ruby**

**Ticket 1: "I see two Bedrock classes in the Anthropic Ruby SDK. Which one is mine?"**
Check the Amazon Bedrock endpoint you call. Traffic to `bedrock-mantle` belongs with `Anthropic::BedrockMantleClient`. Calls to the `InvokeModel` API on `bedrock-runtime` belong with `Anthropic::BedrockClient`.

**Ticket 2: "We run on AWS, so I assumed `Anthropic::AWSClient` was the Bedrock client."**
That class serves Claude Platform on AWS, and it is in beta. For Bedrock, use one of the two classes named in Ticket 1.

**Ticket 3: "Our contract says Google Cloud. Is it `Anthropic::VertexClient` or `Anthropic::GoogleCloudClient`?"**
Find out who manages the offering. Claude Models on Google Cloud (Google managed) uses `Anthropic::VertexClient`. The Anthropic managed variant uses `Anthropic::GoogleCloudClient`, a beta client.

**Ticket 4: "We use Microsoft Foundry. Where is its gem, and can we sign in with Microsoft Entra ID?"**
The main `anthropic` gem already includes `Anthropic::FoundryClient`. With an API key, the constructor takes a resource and the key:

```ruby
anthropic = Anthropic::FoundryClient.new(
  resource: resource,
  api_key: api_key
)
```

For Microsoft Entra ID, swap the credential argument:

```ruby
anthropic = Anthropic::FoundryClient.new(
  resource: resource,
  azure_ad_token_provider: token_provider
)
```

A team that prefers to keep the resource and key out of constructor calls can set two environment variables, `ANTHROPIC_FOUNDRY_RESOURCE` and `ANTHROPIC_FOUNDRY_API_KEY`.